Priya runs IT for an accounting firm that deploys Claude Desktop on third-party (3P). Token spend climbed after staff began turning one model's thinking up to the top for routine emails, and her reminders in the staff chat changed nothing.

She can enforce a ceiling with `maxEffort`. An effort level sets how much thinking Claude puts into a response, and `maxEffort` on an `inferenceModels` entry sets the highest level offered for that model in the Claude and Code tabs. The **Effort** control in the picker doesn't offer anything above it.

```json
{
  "inferenceModels": [
    { "name": "claude-sonnet-5", "maxEffort": "high" }
  ]
}
```

The accepted values are `low`, `medium`, `high`, `xhigh`, and `max`. Users see `xhigh` labelled **Extra**. Priya should check the spelling, because Claude Desktop caps the model at low when it doesn't recognize the value.